**Finishing a task when restricted mode blocks a Claude Code cloud session**

Your options depend on who controls the launch. Anyone can carry out the task locally in the session that is already open. Someone who controls how the session was started can also open a fresh `claude` session, leave off the `--restricted` flag, and create the cloud session there. Both routes answer the same Claude Code error, seen on v2.1.248 and later:

```text
Cloud sessions cannot be created from a --restricted session: they would not enforce it.
```